When Claude Code's `--worktree` flag is given a pull request or merge request reference, the fetch path depends on the host of your `origin` remote. For an `origin` on github.com, Claude Code fetches `pull/<number>/head`. For one on gitlab.com, it fetches `merge-requests/<number>/head`. If the reference is a URL, the host and repository written in that URL are ignored, so the change always comes from `origin`.